**From a compose file to a working address**

At a furniture manufacturer, Dmitri has written his `docker-compose.yaml` so that Claude can reach an inventory tool inside the company network. He still has no address, no certificates and no token for the connection.

In MCP Tunnels (private beta), which links Claude to private MCP servers without inbound ports, a one-time `setup` service produces all of these. With Docker Compose he pastes his API token at a hidden prompt and runs it:

```shell
read -rs API_TOKEN && export API_TOKEN
docker compose run --rm setup
```

The command creates a tunnel via the Tunnels API, generates a certificate authority (CA) and a server certificate, registers the CA with Anthropic, and writes all outputs to `./tunnel-data/`. Dmitri then reads the tunnel domain, which the gateway configuration needs:

```shell
sudo cat tunnel-data/tunnel-domain
```

He must revoke the API token before proceeding to the next step.